Take a classifier and a coding agent, both built with thinking off and both moving to Claude Sonnet 5.6 at `low` effort. Since thinking takes time and draws on output tokens, each needs a higher ceiling. The classifier gains roughly 1,024 tokens, as a chat or support bot would; the agent gains roughly 16,000, as document work would. If the agent began at 8,000, its new total is about 24,000, which passes 21,333, so the SDK requires streaming. The Messages API parameter being raised is `max_tokens`.